Upgrading the Zoom Apps SDK involves more testing than installing. Once the `@zoom/appssdk` entry in package.json has been changed and `npm install` has run, the developer reads the changelog for breaking changes. Every capability is then tried in the Zoom client, `getSupportedJsApis()` is checked for the APIs the app uses, and the app is exercised in the meeting context and the main client context. The browser preview fallback gets a test too, and the `version` parameter of `config()` is updated if needed. These steps make up the migration checklist of the Zoom plugin's zoom-apps-sdk skill.